The `effort` option in the Claude Agent SDK is a lever for cost, alongside bounds such as `max_budget_usd`. Anthropic's documentation recommends the value `"low"` for agents whose only work is reading files. The Claude Cookbook scheduled repository reviewer, a Python agent that reviews a repository read-only on a schedule and returns a verdict with findings, belongs to that category, so the recommendation covers it.